A summer camp's enrolment tool includes several small Python programs for handling PDF forms. How to call them, and what they return, is scattered across code comments and one developer's memory, so Claude's instructions say almost nothing about them.

For an Agent Skill on Claude Platform (a `SKILL.md` instruction file bundled with optional scripts), a useful pattern is a section titled "Utility scripts". Each entry gives the script's name, a one-line purpose, the exact command and the output format:

````markdown
## Utility scripts

**analyze_form.py**: Extract all form fields from PDF

```bash
python scripts/analyze_form.py input.pdf > fields.json
```

Output format:
```json
{
  "field_name": {"type": "text", "x": 100, "y": 200},
  "signature": {"type": "sig", "x": 150, "y": 500}
}
```
````

The developer adds a matching entry for each remaining program. Claude then has both the command to run and a sample of the JSON that ends up in `fields.json`.